Even in `bypassPermissions` mode, Claude Code in the terminal normally asks before a Bash `rm` or `rmdir` deletes a critical path, such as the working directory itself. To let those removals proceed unprompted, launch Claude Code v2.1.311 or later with `CLAUDE_CODE_EVEN_MORE_DANGEROUSLY_SKIP_PERMISSIONS=1` in its environment. The danger is direct, because the prompt that would stop a destructive command like `rm -rf ~` is gone. That makes the variable appropriate only for an isolated environment where losing the contents is acceptable.